Which videos on a YouTube channel lead by views, by watch time or by engagement? Claude can answer with a plugin that also supplies day-by-day numbers: subscribers gained and lost, shares, comments, likes, average view duration, watch time and views. Both the top-video ranking and the daily reporting belong to Windsor.ai for YouTube & Video, made by Windsor.ai.